**Create a Message Batch with curl on Claude Platform on AWS**

Create a Message Batch sends several Messages API requests for processing as one batch. On Claude Platform on AWS, the curl command combines the regional URL, the content type and version headers, AWS SigV4 signing, a session token header, a workspace header and a JSON body with a `requests` array:

```bash
curl https://aws-external-anthropic.$AWS_REGION.api.aws/v1/messages/batches \
    -H 'Content-Type: application/json' \
    -H 'anthropic-version: 2026-10-21' \
    --aws-sigv4 "aws:amz:$AWS_REGION:aws-external-anthropic" \
    --user "$AWS_ACCESS_KEY_ID:$AWS_SECRET_ACCESS_KEY" \
    -H "x-amz-security-token: $AWS_SESSION_TOKEN" \
    -H "anthropic-workspace-id: $ANTHROPIC_AWS_WORKSPACE_ID" \
    -d '{"requests": [{"custom_id": "my-custom-id-1", "params": {"max_tokens": 1024, "messages": [{"content": "Hello, world", "role": "user"}], "model": "claude-opus-5-5"}}]}'
```